Mei built a history viewer for her game studio's lore-keeping agent. It crashes on one entry while trying to measure the length of the text. A teammate had blanked that entry the day before, and Mei had expected such entries to produce an error that her code would catch.

No error occurs. In the Claude API's memory stores (beta), retrieving a redacted memory version succeeds. A memory version is one recorded change in a memory's history, and after redaction four of its fields are set to `null`:

- `content`
- `path`
- `content_size_bytes`
- `content_sha256`

Mei changes the viewer to accept `null` in all four fields, including the file-style label it draws from `path` and the size column it draws from `content_size_bytes`. To decide when to show a "redacted" placeholder, she checks the version's `redacted_at` field.